Amazon Bedrock offers Claude's PDF support for all models, through the Messages API as well as Managed Agents. One condition applies to both APIs on this platform: only base64 sources are accepted. A base64 source is a PDF encoded as base64 data, which in a Messages API call is sent within the request itself.